A sports-statistics bot is stuck in a loop. Its request let Claude run server tools and forced a tool call, then got refused. Resending the original body with the refusal's token is rejected, appending the partial answer is rejected too, and the code keeps alternating.

No version of this retry will redeem the token. Under fallback credit, a Claude API beta (`fallback-credit-2026-07-01`) that credits a retry for what the first model read from its cache, a token can't be redeemed when server tools ran and the request also set an output format or forced a tool. Once both forms are rejected, discard it.

The remaining choice has a price. A retry with no token runs those server tools again and bills them again. The bot should show its caller either that cost or the error.